Consider an assistant on `claude-opus-5-6` that should have `get_weather` early in a conversation, lose it for a stretch and regain it later. With the Claude Messages API beta for mid-conversation tool changes turned on by its beta header, the developer lists every tool in `tools` up front and leaves the array unchanged on all requests. Withdrawing the weather tool takes a `tool_removal` block. Bringing it back afterward, like offering any withheld tool, takes a `tool_addition` block.